For a quarterly review, a finance controller asked whether the number of projects and artifacts staff created was a hard figure or an estimate. The analyst had been adding up daily totals in a spreadsheet and worried about double counting.

In List User Activity (`GET /v1/organizations/analytics/users`, Claude Enterprise plan, `read:analytics` scope), date-range mode covers a window from `starting_date` (inclusive) to `ending_date` (exclusive). For activity recorded with Chat and Cowork unified on, meaning Cowork's features inside claude.ai chat, two creation counts are exact in that mode: `chat_cowork_unified_metrics.chat.distinct_projects_created_count` and `chat_cowork_unified_metrics.sessions.artifacts_created_count`. Each creation belongs to exactly one day, so daily counts never overlap, and their sum across the window equals the true number of distinct creations. The analyst can request the range directly. Recent data may still be revised by a few percent over the following days.